The MCP Enterprise Interest Group concentrates on enterprise deployment challenges for the Model Context Protocol, such as authentication integration, audit and compliance, and gateway behavior. It is not a place for general MCP support or onboarding. Its charter marks introductory MCP topics as out of scope, so the group does not serve as a help desk for people who are new to the protocol.